**I'm building a workshop app on the Zoom Video SDK and can't find breakout rooms anywhere. How do I split people into smaller groups?**

Look for "Subsessions", which the Zoom Video SDK uses instead of native breakout rooms. The Zoom plugin's Video SDK for Web reference (anthropics/knowledge-work-plugins) manages them through `client.getSubsessionClient()`. You create rooms from an array of names, fetch the list and open it, broadcast a message to all rooms when needed, and close them all at the end.

```javascript
const subsessionClient = client.getSubsessionClient();

const roomNames = ['Room 1', 'Room 2', 'Room 3'];
await subsessionClient.createSubsessions(roomNames);

const rooms = subsessionClient.getSubsessionList();
await subsessionClient.openSubsessions(rooms);

await subsessionClient.broadcast('Please return to main session in 5 minutes');

await subsessionClient.closeAllSubsessions();
```

Creating and opening are separate steps: `createSubsessions` takes the names, while `openSubsessions` takes the rooms returned by `getSubsessionList()`.